**Q: We were approved for the Cyber Verification Program and have since opened a second cloud account for another project. What does it take to use our access there? Another round of review?**

A new application isn't necessary. An organization already approved for Anthropic's Cyber Verification Program (CVP), which adjusts cyber safeguards for verified security professionals, can bring in another cloud account by linking it in the Verification Portal. Link it to the same Anthropic organization that holds the approval.

On two platforms, linking is only part of the job. If the new account is on Amazon Bedrock or Google Cloud Agent Platform, you also have to turn on your tier (Defense Access, Red Team Access, or Specialized Access) for that new account.